A help desk technician gets two tickets about the speed option in Code sessions. One developer sees no speedup but no errors. Another, who connects through the company's gateway, has messages failing.

Both symptoms match how fast mode behaves in Claude Desktop on third-party (3P) 20.10192.0 or later. The `supportsFastMode` setting on an `inferenceModels` entry works on the Claude API, on Google Cloud's Agent Platform, and via an LLM gateway, as long as the provider offers fast mode for that model. Refusals differ. If the Claude Console organization disallows fast mode, or Google Cloud turns down a fast request, the session carries on at standard speed. If the Claude API or the gateway rejects fast mode for the model, messages can fail until the user switches fast mode off. The technician tells the second developer to do that.